**Q: Setup token revoked. Done?**

Not yet. On a Claude Enterprise MCP tunnel, revoking a setup token doesn't remove a certificate authority (CA) that the token added, so the tunnel's CAs need checking too.

Print the CA fingerprint of every install of the tunnel. Include stopped installs and any that share a cluster or host. Then ask the Owner to compare those fingerprints with **Certificates** on the tunnel's page in claude.ai.

Do the revoke-and-compare steps once for each setup token. If no setup token was ever created for the tunnel, you can skip them.